# Troubleshooting: "The HTTP+SSE Grace Period Ended. Why Wasn't It Removed That Day?"

**Symptom.** A team running a Model Context Protocol (MCP) integration over the HTTP+SSE transport planned on the transport disappearing from the specification exactly three months after SEP-2596 reached Final. They treated that date as a fixed deletion date.

**Cause.** The date was misread. SEP-2596, MCP's feature lifecycle policy (created 2026-04-17), set three months after Final as the *earliest removal* for HTTP+SSE, meaning the point from which removal is permitted. The actual removal is a decision the Core Maintainers take while preparing a release, and the end of the grace period triggers nothing by itself. The same holds for any MCP feature under the policy: it may sit in the Deprecated state much longer than its minimum deprecation window.

**Why three months and not twelve?** HTTP+SSE was one of two features the specification already described as deprecated before the policy existed. The other was the pair of `includeContext` values `"thisServer"` and `"allServers"`. The policy classified both as Deprecated without retroactively demanding a deprecation SEP (the reviewed proposal that new deprecations require), which also gave "deprecated" and "soft-deprecated" a single defined meaning. Both had been publicly deprecated well over twelve months earlier, so a fresh twelve-month window would have restarted time the ecosystem had already been given. Three months matches the shortest window that expedited removal, the policy's security-risk path, permits.

**Fix.** Move to Streamable HTTP, the migration target named for HTTP+SSE, and check the current specification and its changelog for the transport's present status.

**Limit of the exception.** The grandfathering reaches only features already described as deprecated on the date SEP-2596 reached Final. Later deprecations follow the full procedure.